"Who and where" is a group of intake questions in the pia-generation skill of Anthropic's claude-for-legal privacy-legal plugin, put to the product team before a Privacy Impact Assessment is written. It asks who inside the company can see the data, such as engineers, support or analysts; whether third parties like vendors, partners or analytics providers are involved; where the data is stored, in which region, and on new or existing infrastructure; and how long it is kept, including whether a deletion schedule exists.